**Tamper-resistant Claude Code policy on macOS and Windows**

For organization policy that resists tampering and applies under any API provider, an administrator can place Claude Code's managed settings in a location that only admin privileges can write to. On Windows that location is the registry key `HKLM\SOFTWARE\Policies\ClaudeCode`. On macOS it is the plist named `com.anthropic.claudecode`. Together these make up the plist / registry policy mechanism, which covers those two platforms.